**Benefits of prompt-based hooks**

Prompt-based hooks, the Claude Code hooks with `"type": "prompt"` that let an LLM make the decision, have four benefits according to the plugin-dev hook-development skill. Their decisions are context-aware and rest on natural language reasoning. Their evaluation logic is flexible and needs no bash scripting. They handle edge cases better. They are also easier to maintain and extend.